Devon, a student who looks after his robotics club's repository, has two workflows. One waits for teammates to mention Claude in a comment, and the other runs a review without being asked. Each has a line declaring which style it uses, and he wonders what to put on that line after upgrading.

He should put nothing there. In Claude Code Action v1.0, the v0.x `mode` input, which took values such as `"tag"` and `"agent"`, is deprecated because the action now chooses the mode automatically based on context. Devon removes lines like these:

```yaml
mode: "tag"
```

```yaml
mode: "agent"
```

The migration guide explains how detection works. If a `prompt` is provided, the action runs in automation mode and executes immediately without waiting for @claude mentions. If there is no `prompt` but @claude is mentioned, it runs in interactive mode and responds to the mention.